**Resend, answer, or discard**

Three moves are open to an async tool loop when a Claude Messages API response leaves a server tool or MCP connector call unfinished. Discarding the response from `messages` fits a value such as `max_tokens`, or anything else besides the next two. Resending it with no `user` message following fits `pause_turn`. Answering its `tool_use` blocks together in a single `user` message, without holding a call to the wait tool, fits `tool_use`. These values all come from the response's `stop_reason`.